Workflows in the Claude desktop app's Code tab were changed in Claude Code 2.1.323 (November 12, 2026) to handle usage limits by waiting. When a workflow there reaches a usage limit, it pauses, and it continues after the limit resets. The release described this change for the desktop app's Code tab specifically.